**`multiagent` param, Opus lead plus Haiku worker. Exact nesting?**

For Claude Managed Agents (beta, Python SDK), pass this dictionary as `multiagent` to `client.beta.agents.create` when creating the lead. Here `worker` is the cheap research agent, created beforehand on `claude-haiku-5-5`, and the lead runs on `claude-opus-5-6`:

```python
multiagent={
    "type": "multiagent_20261001",
    "subagents": {"type": "enabled",
                  "predefined_agents": [worker.id, {"type": "self"}],
                  "inline_agents": {"type": "disabled"}},
    "workflows": {"type": "enabled",
                  "predefined_agents": [worker.id],
                  "inline_agents": {"type": "disabled"}},
}
```

The top level holds the type string `multiagent_20261001` and two blocks, both enabled. `subagents` covers delegation to threads and lists the worker plus a copy of the lead. `workflows` covers workflow runs, which suit work with many pieces, and lists only the worker. Each block carries its own `"inline_agents": {"type": "disabled"}`. The SDK sets the `managed-agents-2026-04-01` beta header automatically.